Filing an application or drafting claims is the wrong follow-up for a non-lawyer whose invention screen comes back as PURSUE (warranting a prior-art search and attorney review) or INVESTIGATE (needing more information on an open item). Patent counsel should instead be given two things: the memo recording the screen and the invention disclosure that it was based on. That direction appears in the notice Claude is told to place at the end of the memo for non-lawyer users of `/invention-intake`, a skill in the ip-legal plugin of Anthropic's claude-for-legal GitHub repository.